Cognition, the company that makes the AI software engineer Devin, takes a deliberately narrow approach to product strategy, according to its CEO, Scott Wu. He told Anthropic in a Q&A: "I really don't believe that there's just a single product for all of code or all of software engineering." The question for Cognition, he said, has always been which thing to narrow in on and focus on above all else, and how to turn that thing into a true best-in-the-world experience.